"We shipped five workflows in this thing, and I can't tell which ones people run," says Hana, a product manager at a recipe-planning startup. She also suspects that a recent update introduced failures.

Her team's Claude plugin is listed in Anthropic's directory, the catalog inside Claude where people find and add plugins and connectors. For a plugin listed there, the developer portal reports installs, versions, how often each skill and MCP server runs, and error rates. A skill teaches Claude a workflow, and an MCP server lets Claude reach a product or its data.

Hana can compare the run counts per skill to see which of the five workflows get used, then read the error rates and the version figures to follow up on her suspicion. These portal figures apply to directory listings, not to plugins that are distributed only inside an organization.